**My understanding is that when I connect Claude to PocketSmith, I log in through PocketSmith and can cut the link later. Have I got that right?**

You have. The PocketSmith Complete Access connector, listed in the Claude marketplace, connects Claude to PocketSmith via OAuth, an authorization method. When you connect, you sign in with PocketSmith, and you can revoke access at any time afterwards. While the connection is in place, this connector gives Claude what PocketSmith describes as full secure access to your live PocketSmith data, so that you can work with your finances in plain language.